It is the 17th of the month, and Ingrid, who manages student recruitment advertising for a language school, has been asked whether the team will stay within what was approved. Her spending is split over several ad platforms, so the answer is not visible in any one of them.

The budget-pacing skill in the Supermetrics Ads & Marketing Analytics plugin, listed in the Claude marketplace, addresses this. According to its listing, it works across ad platforms, sets month-to-date spend against budget, and gives a month-end forecast per channel. Because the forecast is per channel, Ingrid can see where each one is heading.

The listing names "budget pacing" and "are we on track with spend" as phrases the skill is used for. It also labels the skill "Analysis only," so budget-pacing reports and forecasts without adjusting spend.